Holding a session ID from the Compliance API's local session list (`GET /v1/compliance/apps/sessions/local`), a Claude Enterprise developer might request `GET /v1/compliance/apps/sessions/local/{session_id}` and get only metadata back. That is what the retrieve call does, just as the list does. The conversation itself sits one path segment further: append `/messages`, giving `GET /v1/compliance/apps/sessions/local/{session_id}/messages`. No extra permission is involved, since listing, retrieving, and reading messages all require the same scope, `read:compliance_user_data`.